**Broken feature, or one that is switched off?**

A feature that no longer works might have been turned off rather than broken, if your organization uses customer-managed encryption keys (CMEK). Which product you're on tells you where to check: Claude Enterprise has its own list of features that CMEK turns off, and Claude Platform has another. When neither the list nor any known CMEK cause explains what you see, take the problem to your Anthropic account team.